Wrapper initialization and event binding form the setup phase of the Zoom plugin's Unity Lifecycle Workflow for the Zoom Video SDK. After the token arrives from the backend, the app initializes the Unity wrapper around the SDK and binds SDK events, and only then joins the session. The operational sequence merges the two into step 2, "Initialize SDK wrapper and event handlers," while the flowchart shows them as separate nodes. The plugin is partner-built and lives in the anthropics/knowledge-work-plugins repository.